**We buy Claude access through another company, and they asked us to set up our own storage bucket for Enterprise Frontier Safeguards. `UserProfileId` is blank by default. Is it safe to leave it?**

In your situation, fill it in and do not deploy without it. The Enterprise Frontier Safeguards (EFS) CloudFormation template needs `UserProfileId` whenever the bucket serves one customer of a company that offers Claude to its own customers. The ID starts with `uprof_`, and that company has it. Append it to the end of the deploy command's `--parameter-overrides`:

```bash
UserProfileId=<your user profile ID>
```

Once set, the roles accept only the calls Anthropic makes for you. If it stays empty, they accept calls made for the entire organization named by `OrganizationId`, which can cover that company's other customers.